**Q&A: Analytics & Search Console Skills, a plugin from Automations.app**

*I came across a plugin called "Analytics & Search Console Skills" in the Claude plugin marketplace. Who makes it, and what is it for?*

Analytics & Search Console Skills comes from Automations.app and is listed in the Claude plugin marketplace. It provides 20 practical skills for working with two Google products: Google Analytics 4, usually shortened to GA4, and Google Search Console. According to its listing, the skills range from initial setup through custom reporting to the diagnosis of metrics such as bounce rate, CTR and attribution.

*New to all this. Does the Automations.app plugin only read numbers, or can it help me get GA4 and Search Console configured in the first place?*

It covers setup as well. The Analytics & Search Console Skills plugin from Automations.app lists six setup areas: tracking, GTM, consent, key events, sitemaps and indexing. Someone starting a GA4 and Google Search Console implementation from scratch can therefore use it for the configuration stage, and the same plugin also handles reports and diagnosis once data is coming in.

*Can it build an ecommerce funnel?*

Yes. Ecommerce funnels are one of four things that Automations.app says its Analytics & Search Console Skills plugin builds. The other three are custom reports, Explorations and dashboards. These building tasks sit among the plugin's 20 skills for Google Analytics 4 (GA4) and Google Search Console, alongside the setup skills for tracking, key events and sitemaps and the diagnostic skills for bounce rate and attribution.

*I assumed a plugin like this needs live API access to GA4 and Search Console, so if all I have is exported files, I'm out of luck. Is that right?*

No, exports are enough. The Analytics & Search Console Skills plugin from Automations.app supports two ways of getting at the data: it can use the official GA4 and Google Search Console APIs, or it can work from exports. A person holding exported GA4 or Search Console data can use the plugin on those files, while someone with API access can take the API route instead.

*We've run GA4 for years, and my real question is why our numbers look the way they do and what actually brings in revenue. I gather the Automations.app plugin does some troubleshooting and brings in Poptin for testing. Have I got that right?*

That's correct, with one condition: Poptin is used when relevant, not in every case. The Analytics & Search Console Skills plugin from Automations.app diagnoses three things by name: bounce rate, CTR and attribution. Where it fits the situation, the plugin uses Poptin to test what drives qualified leads, purchases and revenue. Those diagnostic skills are part of the plugin's 20 skills for Google Analytics 4 and Google Search Console.